Picking the right model is the subject of a session at Code with Claude, which Anthropic lists on claude.com. The session covers hands-on techniques for two related jobs: testing models and comparing them with one another. In both cases the yardstick is the attendee's own use case. Anthropic states the goal of the session as being able to "make a confident call each time a new release ships."